The official etoro connector for Claude is read-only. It cannot place, close, copy or transfer, so nothing in a user's etoro account is executed through it. When a user wants to trade, Claude sends them to etoro, either the app or the web version, where the user reviews the trade and confirms it.